Get Bundle Repositories is a read endpoint among the Claude API's beta organization endpoints for Claude Tag. It is called with GET, and the Bundle's ID goes in the path:

```
GET /v1/organizations/claude_tag/bundles/{bundle_id}/repositories
```

The response lists the GitHub repositories to which that Bundle grants Claude either write access or read-only access, and it identifies them by their current names. Two kinds of access are omitted from the result: access to repositories that belong to a personal account, and access that Claude's GitHub App cannot use now.